Results from just one pilot group cannot show whether an outcome reflects a general pattern or that particular group. Running two or three teams supplies enough data to tell the difference. The best picks have a motivated lead already trying out AI, because such teams uncover real use cases more quickly than an order from above. Anthropic's guide "Deploying Claude across your organization" gives this advice for Claude Cowork pilots and refers to the chosen groups as champion teams.